Mariana leads a six-person mobile team, and the team's Claude Code spend has grown three months in a row. Her first idea is to ask everyone to use it only in the afternoons.

Claude Code has more targeted controls. It charges by API token consumption, so the work divides into seeing and bounding spend, then using fewer or cheaper tokens.

To manage costs:
- track token usage, for example by running `/usage` at the prompt and reading the **Session** block
- set team spend limits

To reduce costs:
- context management
- model selection
- extended thinking settings
- preprocessing hooks

Tracking is a sensible first step for Mariana, because `/usage` breaks a session down by model, with input, output, cache read and cache write tokens. These measures concern Claude Code usage only. Usage limits in other Claude products are covered in the Claude Help Center at support.claude.com.